**Q: In a Claude Code cloud session I approved something for the session, and later it asked me for permission again. Is that a bug?**

It may be intended. Claude Code 2.1.319 (November 6, 2026) changed what cloud sessions do with session-scoped allow rules, meaning approvals that last for the current session, when the session moves to a new worker.

If the session's deny and ask rules can't all be kept at that move, the cloud session drops its session-scoped allow rules. You may then be asked again about something you had already allowed. Both conditions belong to the change: the session moved to a new worker, and its deny and ask rules couldn't all be kept.